**How one legal entity is described for compliance tracking**

To track a company's filings, Anthropic's claude-for-legal corporate-legal plugin stores a fixed set of facts about each legal entity. The `type` field accepts Corporation, LLC, LP or other; `status` accepts active, dormant or dissolving; `registered_agent` accepts CT Corp, National, in-house or other. Alongside them sit `name`, `state_of_formation`, `formation_date` (which may be null), free-text `notes`, and a nested list called `jurisdictions`. Together these fields form the entity record in the entity-compliance skill's `compliance-tracker.yaml`.

```yaml
    type: "[Corporation / LLC / LP / other]"
    status: "[active / dormant / dissolving]"
    registered_agent: "[CT Corp / National / in-house / other]"
```